Team traffic and customer traffic sharing one organization should end up in two. To prepare such an organization for Enterprise Frontier Safeguards (beta, Claude Platform), a company shifts the team-only requests to a separate **Internal use** organization, which the Verification Portal can either create or link from an existing one. Be sure before proceeding, because creating and linking both join the two organizations irreversibly. For the original organization that had both kinds of traffic, the answer to select in the portal is **Customer use**, the label for products or services used by people outside the business.